**Rollout checklist for administrators: Claude Code 2.1.101 and 2.1.108**

Use this list when reviewing organization-wide configuration against two releases: 2.1.101 (April 10, 2026) and 2.1.108 (April 14, 2026).

- [ ] **Certificates.** Version 2.1.101 made trust in the OS CA certificate store the default, which let enterprise TLS proxies work with no additional setup. Set `CLAUDE_CODE_CERT_STORE=bundled` only where Claude Code should rely on its bundled CAs alone.
- [ ] **Plugin hooks.** Confirm which plugins your managed settings force-enable. From 2.1.101, the hooks of those plugins ran when `allowManagedHooksOnly` was set.
- [ ] **Tracing.** Beta tracing in 2.1.101 started honoring `OTEL_LOG_USER_PROMPTS`, `OTEL_LOG_TOOL_DETAILS` and `OTEL_LOG_TOOL_CONTENT`. Sensitive span attributes stopped being emitted unless opted in, so a dashboard that reads them depends on that opt-in.
- [ ] **Prompt cache lifetime.** Version 2.1.108 introduced `ENABLE_PROMPT_CACHING_1H` for a 1-hour TTL (time to live) on API key, Bedrock, Vertex and Foundry. `FORCE_PROMPT_CACHING_5M` arrived with it to force a 5-minute TTL. Search deployment scripts for `ENABLE_PROMPT_CACHING_1H_BEDROCK`, which that release deprecated while continuing to honor it.
- [ ] **Ramp-up material.** Ask an experienced user to run `/team-onboarding`. Added in 2.1.101, the command generated a ramp-up guide for teammates from that user's local Claude Code usage, so it should be run where that usage exists.

Each user can confirm the installed version with `claude --version`.